**Will Claude Code prompt before calling a connector tool on an Enterprise plan?**

Prompt-free calls need approval from two places, and the tighter one prevails. A member on the "Custom" role must be allowed by their connector permissions and also by Claude Code's Managed Settings policies. Be careful with Claude Code sessions in Claude Desktop running locally or over SSH: setting a role to "Always ask" doesn't produce a confirmation there. Unless the organization-wide tool policy is also "Always ask," Claude Code's own permission mode and saved rules decide, so a tool may run unprompted. The general rule is most-restrictive composition of Managed Settings and connector permissions.